The Expedia plugin for Claude handles hotels and flights in different ways. For hotels, a user searches by destination and dates, and the results can be seen on a map. For flights, the plugin lets the user compare options side by side. Both kinds of search take place inside Claude, and the plugin is currently available for travelers in the US.